An independent developer of a language-learning app has never run a formal study. He has a pile of store reviews, a support inbox, and a CSV export from a satisfaction survey, and he doubts that any of it counts as research material.

All three qualify for the `/research-synthesis` skill in the Design plugin, published in Anthropic's anthropics/knowledge-work-plugins repository. The skill distills user research into themes and recommendations, and it accepts six kinds of input:

- interview transcripts or notes
- survey results, as CSV or pasted data
- usability test recordings or notes
- support tickets or feedback
- NPS/CSAT responses
- app store reviews

His reviews fall under the last item, his inbox under support tickets or feedback, and his export under survey results. He can supply the survey either as the CSV file or by pasting the data.